Gabriel, a contractor for a veterinary clinic chain, planned to host the endpoint under a subpath of an existing site. It is also not on the public internet yet, so he hopes that bypassing the test will let him enter that longer address.

It will not. For a Claude Tag gateway, the audience, the value the gateway requires each token to name, is the gateway's https root URL with no path or query string, in the form `https://gateway.example.com`. The console's connection check sends its requests to that address itself. As the README of the gateway sample (anthropics/claude-tag-wif-gateway-sample) explains, the console accepts only that address form whether or not the check is skipped. Skipping is meant for a gateway not yet reachable from the internet, which fits Gabriel's case, and then no check runs. He still needs a root address.